# Reading the frontmatter of the math-proof siege skill

The `SKILL.md` file of the siege skill, part of the math-proof plugin for Claude Code, opens with frontmatter that includes these lines:

```yaml
argument-hint: "[NAME=value ...] [DIR=run-directory] <problem statement | problem-file>"
disable-model-invocation: true
disallowed-tools: WebSearch, WebFetch, AskUserQuestion
```

The argument hint matches the command. A user types `/math-proof:siege`, then any NAME=value settings, then the problem stated in full or the path of a file holding it. `DIR=run-directory` names the run directory.

Three tools are disallowed: WebSearch, WebFetch and AskUserQuestion. The body of the skill addresses the Claude session as the orchestrator, the party that launches judge and worker subagents, and tells it: "Work unattended to the end: there is nobody to answer questions."

The `allowed-tools` line names three groups:

- **Tools:** Read, Write, Edit, Glob, Grep and Agent.
- **The script:** Bash calls to the skill's `scripts/ledger.py` through `python3` or `python`, for example `Bash(python3 ${CLAUDE_SKILL_DIR}/scripts/ledger.py *)`.
- **Shell commands:** `mkdir`, `cp`, `mv`, `cat`, `test`, `ls`, `wc`, `cmp`, `grep`, `printf` and `echo`.

One of those commands has a stated use. The orchestrator runs `test -s` to learn whether a worker's answer file exists, and it is told not to read those files itself. Whether an answer is finished is for the bookkeeping script to decide. The orchestrator acts on the one mechanical verdict the script prints, keeps the files in order, and follows the steps exactly, with no skipping, merging or reordering on the grounds that a problem seems easy or hard. Where a judge will read something, the orchestrator hands over files and does not restate the mathematics in its own words.